**How `auth.claude.com` tells that a request is for Linked billing**

Among the fields that your back end POSTs to `https://auth.claude.com/v1/oauth/par` to begin a customer's approval, two identify what kind of request it is. For Linked billing (Claude Platform OAuth, beta), set them as follows in the JSON body of that pushed authorization request, next to the client ID, scope and other fields:

```python
"connection_type": "organization_shared",
"connection_auth_target": "platform",
```

The marking fields are `connection_type` and `connection_auth_target`.